**Worked example: rewriting a vague SQL injection finding**

The report spec of the Claude Security plugin for Claude Code sets its quality bar with a made-up finding. It rejects this text:

> The code may be vulnerable to SQL injection. Consider using parameterized
> queries as a best practice.

and accepts this one:

> **Impact.** Any unauthenticated caller of `GET /users?name=` can read every
> row of the `users` table, including password hashes and email addresses.
>
> **Where.** `api/app.py:3` in `get_user` — CWE-89
>
> **What.** `name` arrives from the query string in `handlers.py:41` and is
> interpolated into the SQL string with `%`. No escaping or validation runs on
> the path between them; the `validate_name` call in `handlers.py:38` checks
> length only.
>
> **Exploit scenario.** `GET /users?name=' OR '1'='1` makes the WHERE clause
> tautological and returns the full table in the JSON response.

The accepted version drops "may be" because the spec forbids hedging: a real finding is not softened out of politeness about the code. The same rule bans padding, meaning a nit inflated to look thorough, and it accepts "No findings" as a complete report, worth more when it states what was and was not covered than a page of maybes.

The locations `api/app.py:3` and `handlers.py:41` satisfy the requirement that each finding cite a real `file:line`. According to the spec, a wrong line costs more than an omitted finding, since the reader's trust in the rest of the report erodes while they hunt for it.

The exploit scenario is reasoned, not observed. A scan by the plugin executes none of the repository's code: no tests run, no exploit is fired and no proof-of-concept is validated. The report must say that its findings come from reading rather than imply a demonstration.